srt-proxy, the HTTP proxy that Anthropic's Sandbox Runtime can run standalone, sends clean requests upstream. Hop-by-hop headers, in any spelling, and request trailers never reach the upstream server. Credential headers are replaced too: when the decider, the separate process ruling on requests, places a credential through an allow verdict's `cred` and `credential` fields, the client's own credential headers are removed first.

```json
{"t":"verdict","id":7,"action":"allow",
 "cred":"api","credential":"<1-8 KiB of printable ASCII, no spaces>"}
```